**Q: I count six methods on the Agent SDK's `SessionStore`. I have to write all of them, right?**

No, only two are required. A `SessionStore`, the Claude Agent SDK adapter that mirrors session transcripts to your own storage, must have `append` and `load`. The other four are optional. TypeScript calls them `listSessions`, `listSessionSummaries`, `delete`, and `listSubkeys`. Python calls them `list_sessions`, `list_session_summaries`, `delete`, and `list_subkeys`, and there you can either omit them or raise `NotImplementedError`.

You don't need to define the types yourself. `SessionStore`, `SessionKey`, `SessionStoreEntry`, and `SessionSummaryEntry` are exported from `@anthropic-ai/claude-agent-sdk` in TypeScript and from `claude_agent_sdk` in Python:

```python
from claude_agent_sdk import (
    SessionKey,
    SessionStore,
    SessionStoreEntry,
    SessionSummaryEntry,
)
```